**`AgentCustomToolUse`: one response per permission (Managed Agents, Rust SDK)**

`AgentCustomToolUse` asks a Claude Managed Agents (beta) client to deal with a custom tool, one implemented in the client's code. The response depends on `evaluated_permission`:

- `Allow`: run the tool and send `user_custom_tool_result(&call.id, output)`, with `output` as a `String`.
- `Ask`: send a confirmation. An allowed call runs only after the server echoes that confirmation.
- `Deny`: send nothing, because the server answers the call.

```rust
// The Allow case. run_custom_tool is your function; UserEvent = BetaManagedAgentsEventParams
let output: String = run_custom_tool(&call.name, &call.input);
let result = UserEvent::user_custom_tool_result(&call.id, output);
events.send(EventSendParams::builder().session_id(&session.id).events([result]).build()).await?;
```